**Can any bot join a Zoom meeting as host just by setting the role to 1 in the signature?**

No. The `role` field in a Zoom Meeting SDK JWT signature (the server-generated token that every SDK join needs) takes two values. A value of 0 joins as a participant, meaning an attendee. A value of 1 joins as host, but it comes with a condition: according to the bot authentication reference in the Zoom plugin of Anthropic's knowledge-work-plugins repository, joining as host requires being the meeting owner or having the host key. If your bot meets neither condition, it does not qualify for role 1, and role 0 is the value for joining as an attendee.